After finishing "Try It Out: Steerability" in the Claude Academy course "AI Capabilities and Limitations", a learner has two of the 13 lessons left. The next one is "When Properties Collide", and "Next Steps" comes after it as the final lesson ahead of the quiz. These two closing lessons share a section whose title is "Putting it all together and next steps".